**A repair guide where every step takes a while**

Field technicians use an appliance-repair assistant on Claude Opus 5.5. Each instruction sends them off for twenty minutes or so. The developer has a timer pinging the API during every wait so that the manuals stay cheap to re-read.

Those pings are keep-alive requests, which refresh Claude's 5-minute prompt cache (the discounted store of a request's repeated prefix). For this traffic they are the costlier route. On Claude Opus 5.5 and Claude Sonnet 5.5, the 1-hour cache duration is the better choice when every turn follows a pause of more than 5 minutes and few pauses exceed an hour.

Anthropic's measurements on both models had keep-alive requests a few percent above the 1-hour duration at 6-minute pauses, and over 50% above it at 45-minute pauses. He removes the timer and starts new conversations on the 1-hour duration.